**Readiness assessment before multiplayer AI**

"Building Effective Human-Agent Teams," a Claude Academy course, advises a team to take an honest look at how ready it is before it brings in multiplayer AI, that is, before AI agents join the team's work. The reason is practical: a team that understands where it currently stands is better placed to plan a successful multiplayer AI launch in its organization. The assessment therefore comes ahead of the agents' arrival.